Finding the root cause of an agent incident, and establishing accountability for it, requires following each decision back to the event that set it off. Auditing covers a different view, because it records events on the systems and services an agent touches. Insight into the agent's own conduct, such as the sub-agents it spawns, the tools it calls and its internal actions, comes from chaining logged actions into full sequences. Anthropic's Zero Trust guide for AI agents calls this capability traceability.